**Choosing a rollback target for self-hosted Claude Managed Agents. Is "has grants" versus "doesn't have grants" the only compatibility line in the grant config?**

There's a second line, and it sits inside the setting itself. Workload authorization grants (in beta) are short-lived signed tokens that your server trades for an agent's OAuth access token, and they are configured under `agent_identity.wag`. Not every release has `client_id` under that setting. A release that lacks it can't start if `client_id` is set, even though the release supports grants.

So check two things about your target. If it is 0.17 or earlier, `agent_identity.wag` can't be set at all. If it is later, find out whether it has `client_id` before you carry that value over.